The create-version endpoint, `POST /v1/organizations/plugins/{plugin_id}/versions`, stores another version of an existing plugin and responds with that version. It belongs to the Claude Enterprise Plugins API and needs the `write:plugins` scope. Only an organization-owned plugin in a `manual` marketplace can be the target. Aim it at a member-owned plugin and the response is `403`. Aim it at a plugin whose marketplace is synchronized from Git and the response is `400`; such a plugin is updated by changing the repository.